Claude Tag, the product that adds Claude to a team channel, can learn a repository's conventions from being taught once. Examples of such conventions are where files go and what a pull request must include. After that, Claude can follow them every time it works in that repository, including when it fixes a reported bug.